**Workshop exercise: reviving a dormant Claude chatbot**

*Scenario.* A hobby project, untouched since early 2026, has two code paths. Short chat turns go to `claude-3-haiku-20240307`. A "read my whole archive" command sends about 300k tokens to Claude Sonnet 4.5. Both paths now fail.

*Step 1: date the failures.* The chat path stopped working on April 20, 2026, when Claude Haiku 3 was retired and all requests to it began returning an error. The archive path broke on April 30, 2026, when the 1M token context window beta ended for Claude Sonnet 4.5 and Claude Sonnet 4. Requests above the standard 200k-token window returned an error from then on.

*Step 2: replace the chat model.* Anthropic's recommended upgrade from Claude Haiku 3 was Claude Haiku 4.5. The archive command needs a model that includes the 1M window, such as Claude Sonnet 4.6.

*Step 3: consider where to call it.* Participants who are Amazon Bedrock customers have a second route to Claude Haiku 4.5. On April 16, 2026, Claude in Amazon Bedrock opened to all Bedrock customers, with Claude Haiku 4.5 and Claude Opus 4.7 available self-serve from the Bedrock console. Requests went to the Messages API endpoint at `/anthropic/v1/messages`, in 27 AWS regions with global and regional endpoints.

*Step 4: get current reference material.* Make the edits in Claude Code. The Claude API skill, an open-source Agent Skill released on April 29, 2026, was bundled with it and gave Claude up-to-date reference material for the Messages API and Claude Managed Agents across eight languages. It was also published at https://github.com/anthropics/skills/tree/main/skills/claude-api.